To lower the cost of an always-on agent, Anthropic advises using prompt caching and keeping small the material that every run (one period of work) must load first. That material consists of memory files, tool definitions, and the system prompt. When a run opens a new session, nothing else is present except the triggering events; when it resumes an existing session, the earlier runs' messages and tool calls return as well. The guide "Building always-on agents" labels the part present on every run the context "overhead."